A presentation designer at an asset manager set every font, color and table width in a fund update by hand. Colleagues now want new figures dropped in, and she fears the layout will come back altered.

Phase 4 of the deck-refresh skill addresses this. The skill, part of the pitch-agent plugin in Anthropic's anthropics/financial-services repository, tells Claude to make the smallest edit that accomplishes each change. For text in a shape, Claude changes the value and leaves font, size, color and bold state exactly as they were: if `$485M` is 14pt navy bold inside a sentence, `$512M` is 14pt navy bold inside the same sentence. For a table, Claude changes the cell and leaves the table alone.

Nothing Claude didn't need to touch gets reformatted, because the skill treats the deck as the authority on formatting. It tells Claude, "you're a surgeon, not a renovator."